**Q: I run onboarding at a small firm, and a colleague told me that Chronograph's new hires now start contributing in their second week thanks to Claude. Did they get that right?**

Yes, that matches what Anthropic reports. Its case study on Chronograph, a portfolio monitoring and analytics platform for institutional private equity investors, says Claude enables new hires to contribute in Week 2. The earlier baseline at Chronograph was 2+ months before a new employee reached that point. The company uses Claude Enterprise, and the Week 2 result is one of the headline figures in the case study, next to 100% adoption across 150+ employees.